`tests.json` is a protected file in Anthropic's archived riv2025-long-horizon-coding-agent-demo repository, the autonomous coding agent built for the AWS re:Invent 2025 demo. The project's security layer refuses any bash command that touches the file through `sed`, `awk`, `jq`, `python3`, redirection or similar means. This block is intentional. The approved way for the agent to change `tests.json` is the Edit tool, paired with screenshot verification.